Request retries in an eval runner for a Claude-powered app should meet two conditions. They back off with jitter, meaning a randomized variation in the wait between attempts, and they are counted instead of being silently absorbed. Confirming both is one of the checks that must pass before round 1 of hill-climbing, the loop of changing the app and re-running a fixed eval.